**Code review: returning customers are not remembered**

The change under review handles a repeat visit to a shopping agent on Claude Managed Agents, using the Python SDK and memory stores (public beta; the API may change before general availability). A memory store is a named container of text files that the agent reads and writes.

```python
store = client.beta.memory_stores.create(
    name="Shopper Preferences",
    description="Personal shopping preferences for a single customer.",
)
session = client.beta.sessions.create(
    agent={"type": "agent", "id": agent.id, "version": agent.version},
    environment_id=environment.id,
    resources=[{"type": "memory_store", "memory_store_id": store.id,
                "access": "read_write", "instructions": instructions}],
)
```

**Blocking.** This creates another store on each visit, so the agent starts without the notes from earlier ones. The session should be new and the store should be the existing one. Reuse the `memory_resource` dictionary from the first visit, which points at the original `memory_store_id`:

```python
session_two = client.beta.sessions.create(
    agent={"type": "agent", "id": agent.id, "version": agent.version},
    environment_id=environment.id,
    resources=[memory_resource],
)
```

**How to verify.** The Claude Cookbook example of April 24, 2026 (default model `claude-sonnet-4-6`) shows the result to aim for. Its store, also called "Shopper Preferences", was mounted at `/mnt/memory/shopper-preferences`. In the second session the customer asked for a work bag and restated nothing, yet the agent listed that directory, read `preferences.md`, and brought up earth tones, the under-$200 budget and vegan leather only before recommending.

**Follow-up.** Keep a mapping from user IDs to store IDs in our database. The application can read, edit or delete memory documents through the API, which is how we would build a "What we know about you" page, sync memories to our database, or let a human reviewer fix an agent's mistake.